An insurance company already keeps a tidy set of roles in Claude, including one for department heads. Anton, an Owner, would like the ability to run team usage reports to come from that existing role and not from a separate one generated for him.

Claude Enterprise allows this for smart reports. By default, delegated access works through an automatic custom role named **Smart Reports delegates**, which carries the **Smart Reports delegated admin** permission. An organization can grant the same permission through its own roles instead. Anton opens **Organization settings > Roles**, finds **Smart Reports delegated admin** under **Product controls**, and adds it to the department head role.

That step isn't enough on its own. Each person still needs a scope, meaning the groups, departments, or cost centers they may report on. Scopes are chosen per person in **Manage access** on the smart reports page.